# The Fallback Proposal Layout in the proposal-builder Skill

Anthropic's Small Business plugin, published in the GitHub repository anthropics/knowledge-work-plugins, includes a skill called proposal-builder. Its first rule on layout is that Claude uses the business owner's own proposal template when one exists. The reference file `proposal_structure.md` holds the fallback for everyone else, and the same layout is what Claude offers as a template to an owner who has never had one.

The fallback has ten parts, in this order:

1. Header
2. What you asked for
3. What we'll do
4. What's not included
5. Assumptions
6. Investment
7. Timeline
8. Terms
9. Next step
10. Signature block

The header identifies the deal. It gives the owner's business name and contact, the customer's name and contact, the date, a proposal number and a validity date. That last item protects the owner when material prices move. A validity window appears again under Terms, alongside the deposit, payment schedule, change-order process and warranty.

Of the ten parts, the skill calls "What's not included" the most valuable. Its argument is that service businesses lose money in scope disputes, and that those disputes begin with what nobody wrote down. The list should therefore contain anything a reasonable customer might assume is covered.

Two short parts close the document. "Next step" is a single sentence that gives the customer an actual instruction, and the skill rules out "we look forward to hearing from you" as a substitute. The signature block follows, for both parties and with dates. When DocuSign routes the proposal, its fields are placed in that block.